# Review notes on a Claude Tag runbook for AWS access

A team drafted a runbook for giving Claude Tag access to an S3 bucket through an AWS role connection, set up under **Cloud roles** on the **Federated agent access** admin page. Four lines needed correcting.

**Draft: "Generate an access key and store it in the role connection."**
This mixes two mechanisms. Storing a key is what the AWS SigV4 credential is for. A role connection keeps no access key in Claude, since Claude signs in to the IAM role with a short-lived identity token.

**Draft: "If the dialog says to enter a role ARN like `arn:aws:iam::123456789012:role/ClaudeTag`, paste the ARN again."**
The message means the **Role ARN** field in the **Connect an AWS role** dialog refused the value. The usual reason is an ARN from the AWS GovCloud (US) or AWS China partition, which can't be connected, so the runbook should say to check the partition first.

**Draft: "For each additional team channel, connect the role again in a new bundle."**
That leads to "This role is already connected in the bundle". An access bundle holds the connection and determines where it applies, and a role fits in one bundle only. Reword the step: apply the bundle that already holds the role wherever the role is needed.

**Draft: "Verify by sending `@Claude` a direct message."**
A direct message is a personal session, so Claude reports HTTP 403 with a reason starting `request blocked: federated connections work only in agent sessions`. The test belongs in an agent session: start a new thread in a Slack channel where the connection applies. Add the same instruction as the remedy for anyone who sees that 403 later.